**The shape of an answer to a wait call**

An astrophotography app stacks hundreds of night-sky exposures in the background. When Claude asks to pause for the job, the developer invents a special reply format with its own status values.

Nothing special is needed. For async tools on the Claude Messages API, the pause is a `wait` tool call, and Anthropic's Python example answers it with an ordinary `tool_result` that has no `status` field. Its content is one of three texts: a late (final) result is ready, a call is still running without news, or nothing is running. The elapsed time comes from `time.monotonic()`.

```python
hold_start = time.monotonic()
late_results = take_finished(limit)
held_seconds = int(time.monotonic() - hold_start)

if late_results:
    wait_answer = "A result arrived."
elif running:
    wait_answer = f"No news. The wait ended after {held_seconds} seconds."
else:
    wait_answer = "No call is running."

result = {"type": "tool_result", "tool_use_id": call.id, "content": wait_answer}
```

`take_finished(limit)` waits for a background call, and `running` holds the unfinished ones.